**Q: Porting a Claude client from App Service to a VM Scale Set. What replaces `IDENTITY_ENDPOINT`?**

The Azure Instance Metadata Service (IMDS). VMs and VM Scale Sets get their Microsoft Entra JWT for Claude API federation from IMDS, once a managed identity is attached to the resource. Three parts of your token request change:

- The URL becomes `http://169.254.169.254/metadata/identity/oauth2/token`.
- The header becomes `Metadata: true`, in place of App Service's `X-IDENTITY-HEADER`.
- The version becomes `api-version=2018-02-01`, where App Service used `2019-08-01`.

The overall flow stays as it was. Your code still fetches an Entra-issued JWT for its managed identity and exchanges it at Anthropic's `POST /v1/oauth/token` for a short-lived access token.